Tomasz wrote an import script that stores each workspace's opt choice as a true-or-false column. It crashed overnight on a record that was neither an opt-in nor an opt-out.

The script reads clearance activities from the Claude Compliance API (`GET /v1/compliance/activities`), and a boolean is too narrow for that data. The `opt_decision` field has three possible values: `"opt_in"`, `"opt_out"` and `"unspecified"`. It appears on `platform_clearance_workspace_grant_request_set`, where it says whether a workspace is opted in or out of a clearance grant, and on `platform_clearance_workspace_program_request_set`, where it says the same about a clearance program.

Tomasz should keep the value as text or a three-way enum and handle every case, for example in Python:

```python
labels = {
    "opt_in": "opted in",
    "opt_out": "opted out",
    "unspecified": "unspecified",
}
label = labels[activity["opt_decision"]]
```